Aisha edits a regional events newsletter. Some weeks she needs someone to say whether a draft is ready to go out, other weeks whether a stated fact holds, and sometimes which category a listing belongs in. She wonders whether one service can take all three kinds of question.

Countersignatory, an exchange plugin in the Claude marketplace that sells bounded human judgments, has three task templates that match them. The approval template returns approve or reject, with a reason. The verification template returns true, false or `cannot_tell`, with a reason. The judgment template returns one label chosen from up to 10, again with a reason. Every answer also says who gave it and how that person is disclosed, so Aisha would know whose call she was reading.